Imagine one company running two self-hosted Claude Managed Agents installs: the first sends model calls to Google Cloud, and the second sends them through an in-house model gateway. Both want a model that came out after their server release, yet they edit different settings. The gateway install (`gateway`) adds the model to `model_map`. The Google Cloud install (`vertex`) adds it to `model_id_overrides`, the same setting that a Microsoft Foundry install (`foundry`) would use. Each install then restarts its servers.